**Claude in Excel and Claude in PowerPoint compared, as of February 5, 2026**

Anthropic's Claude Opus 4.6 finance announcement covered both products.

| | Claude in Excel | Claude in PowerPoint |
|---|---|---|
| Status | Existing product, updated | New, a research preview in beta |
| Plans | All paid Claude plans | Max, Team, and Enterprise only |
| Before producing work | Improved at planning and at clarifying assumptions with users | Reads existing layouts, fonts, and masters |

Claude Opus 4.6 itself and Cowork, a way to use Claude in the desktop app, matched Claude in Excel in being available on all paid plans.

**Excel.** The update added support for pivot table editing, chart modifications, conditional formatting, sorting and filtering, data validation, and finance-grade formatting. Two usability additions came with it: auto-compaction for long conversations and drag-and-drop multi-file support.

**PowerPoint.** Claude sits in the PowerPoint sidebar and creates new work in-line. It can build a deck from a client template, make targeted edits to existing slides, or generate a first-pass presentation from scratch.

**Customer comments.** Lloyd Hilton, Head of Hg Catalyst, said that Claude in Excel powered by Claude Opus 4.6 was "a significant leap forward" for work from due diligence to financial modeling, automating complex analysis of unstructured data with minimal prompting. Ben Letalik, Sr. Director of Digital Transformation & Innovation at BCI, one of Canada's largest institutional investors, praised Opus 4.6's speed, precision, and capacity for complex tasks like multi-tab analysis in Claude in Excel.

Two other executives commented on the model's spreadsheet and slide work more generally. Shortcut AI Co-Founder and CTO Nico Christie said real-world tasks that challenged Opus 4.5 suddenly became easy, a watershed moment for spreadsheet agents on Shortcut. Hebbia CTO Aabhas Sharma said that with Opus 4.6, financial PowerPoints take minutes instead of hours, with better attention to detail, spatial layout, and content structuring.